Long SQL scripts that Claude passed to a tool in cloud sessions arrive clipped in a car rental company's query library, and some of them will not even parse as tool arguments.

The Compliance API remote session messages endpoint, open to Claude Enterprise organizations, caps tool blocks with two parameters: `tool_use_input_max_bytes` for calls and `tool_result_max_bytes` for results. Both default to 10,000 bytes. Pass a larger number, or `-1` for the server maximum of about 1 MiB for each string:

```bash
curl --fail-with-body -sS -G \
  "https://api.anthropic.com/v1/compliance/apps/sessions/remote/cse_01WpQrStUvXyZaBcDeFgHjK6/messages" \
  -H "x-api-key: $ANTHROPIC_COMPLIANCE_ACCESS_KEY" \
  -H "anthropic-version: 2026-10-21" \
  --data-urlencode "tool_use_input_max_bytes=-1" \
  --data-urlencode "tool_result_max_bytes=-1"
```

A value of `0` returns 400 Bad Request. The parse failures come from clipped `tool_use` inputs, which are not valid JSON. Parse an input only when its block is not marked `"truncated": true`.